Once the evaluation for Anthropic's Text-to-SQL with Claude cookbook has been run, its results can be inspected with Promptfoo, the same tool that ran the tests. The evaluation README in the claude-cookbooks GitHub repository, at `capabilities/text_to_sql/evaluation/README.md`, gives a single npx command for viewing them:

```
npx promptfoo@latest view
```